**A 404 when delivering a tool result on a thread**

The team behind a home renovation quoting app keeps each customer conversation on a message thread in the Claude Messages API. Supplier price lookups are slow, so the app sends their results afterward. The error handler was written to expect only 400 responses, and one day a result delivery fails with a status that it doesn't recognize.

The app uses async tools, meaning its requests have the wait tool, a running result (`status: "running"`), or a late result that follows an earlier result of the same call. Validation problems with such requests are generally 400 `invalid_request_error` responses. On a message thread, though, a request that sends a tool result can also get a 404 error, `thread_not_found`.

The code that delivers supplier results should therefore handle two cases: the 400 validation errors and the 404 `thread_not_found` error.